A Claude Managed Agents deployment can stop firing on its own while still accepting runs that someone starts by hand. In the beta deployments API, where a deployment is an agent configured with an environment, credentials, initial events and an optional schedule, this state appears as the `status` value `"paused"`. Take a deployment scheduled for weekdays at 9am with `0 9 * * 1-5`: while it is paused, that automatic trigger is suppressed, yet a manual run remains allowed.